# Automatic turn resumption in the Anthropic Python SDK

A turn is Claude's reply to one call, and a response from the Claude API can end before the turn is finished. The Anthropic Python SDK handles this with `BetaAutoResumeMiddleware`. The middleware watches for three kinds of early stop: reaching `max_tokens`, hitting the server timeout, and `pause_turn`. After any of them it sends a follow-up request that picks up where the response ended, so the caller gets the whole turn from a single call.

```py
from anthropic import Anthropic, BetaAutoResumeMiddleware

client = Anthropic(middleware=[BetaAutoResumeMiddleware(max_resumes=3)])
```

The object belongs directly in `middleware` or in `with_middleware()`. Nesting it inside another middleware breaks two things: threads stop resuming, and tool runners disregard its limits.

Two arguments bound the work, and you pass one or both. `max_resumes` caps how many times one turn is resumed. `should_resume` is a function consulted at each stop, and it may be async when the client is async. A turn that reaches the limit comes back in whatever state it is in. A message thread, the beta feature that keeps a conversation on the server, resumes its turns under these same limits.

Because a turn may now span several requests, `max_tokens` and `timeout` describe each request separately and do not cap the turn as a whole. When one of the resuming requests fails, your call raises that request's error.

Some requests cannot be continued. The API is unable to resume most requests that have a small `max_tokens`, `stop_sequences`, an output format or a strict tool.